`subject_prefix` should normally hold the complete SPIFFE ID, the identity that Idira Secure Workload Access (SWA) assigns to a workload, so that the Workload Identity Federation rule gives Claude API access to that workload only:

```json
"match": {
  "subject_prefix": "spiffe://prod.example.com/k8s-nodegroup/ns/my-namespace/sa/my-service-account",
  "audience": "https://api.anthropic.com"
}
```

The value above contains no wildcard. Add `*` only if part of the workload's SPIFFE ID changes. For an ID that stays the same, the full string keeps the rule as narrow as possible.